**Q: How do I get colored text and a shaded header bar in pdf-lib?**

Use `page.drawText` for styled text and `page.drawRectangle` for the bar, and give both a color built with `rgb()`. In the invoice example from Anthropic's PDF skill reference (anthropics/skills), `width` and `height` come from `page.getSize()` and `helveticaBold` is a font embedded with `embedFont(StandardFonts.HelveticaBold)`:

```javascript
page.drawText('Invoice #12345', {
    x: 50,
    y: height - 50,
    size: 18,
    font: helveticaBold,
    color: rgb(0.2, 0.2, 0.8)
});

page.drawRectangle({
    x: 40,
    y: height - 100,
    width: width - 80,
    height: 30,
    color: rgb(0.9, 0.9, 0.9)
});
```

`drawText` takes the string plus `x`, `y`, `size`, `font` and `color`. `drawRectangle` takes `x`, `y`, `width`, `height` and `color`, and here it serves as a header background.